The dashboard offer in the ip-legal portfolio skill, part of Anthropic's claude-for-legal repository, is something Claude is told to make when a deadline report from `/ip-legal:portfolio --report` lists more than about 10 assets, or any time the user asks. The offer is shaped for portfolio data and covers three things: counts by registration status (live / in grace / lapsed / pending), a deadline timeline, and a sortable portfolio table showing jurisdiction, type and next-action date.